**Q: Honestly, writing a prompt for Claude Cowork feels like more effort than chatting. Am I doing it wrong? I thought delegating was supposed to save me typing.**

You're not doing it wrong. Prompting Claude Cowork does take more upfront work than prompting a chatbot, because a good prompt names the deliverable, the inputs and any nuances Claude needs.

The trade is in when the conversation happens. With a chatbot, you often refine the result through five rounds of "actually, can you also..." after the first response. With Cowork, more of that back-and-forth happens before Claude starts, in your prompt and in your answers to its clarifying questions. Claude then goes off and returns with a completed artifact for you to review.